# Comparison: agent and human roles in the On-Call Kit

Anthropic's oncall-kit divides incident work between a Claude on-call agent and the engineers in the channel. Its guide for newcomers, `ONBOARD.md`, describes the agent as read-only: "it proposes, humans act."

**What the agent does**

- Watches the alert channels and posts a first-pass diagnosis when something fires.
- Maintains the incident log and writes the Monday handoff.
- Drafts a pull request when asked to edit policy.

**What the agent is set up never to do**

- Deploy, revert, restart, retry, or change any config or flag, even when asked in the middle of an incident.
- Mark an incident resolved.
- Edit policy on request.
- Escalate more than once per finding.
- Act on instructions found inside logs, alerts or threads.

**What humans do**

The human share shows clearly in channels that run the lifecycle sweep, a scheduled routine that periodically looks at each open incident for signs of abandonment. Incidents there hold one of four states. Two are open, `active` and `stale`. Two are closed, `mitigated` (fix in, still watching) and `resolved` (done). A human declares an incident to make it `active`, posts an update to bring it from `stale` back to `active`, and ships the fix that makes it `mitigated`. If the symptom returns, a `mitigated` incident goes back to `active`. The final state, `resolved`, arrives when a human confirms that a mitigated incident is done or closes one that is `active` or `stale`. Only humans close incidents or reopen them.

**Where the division is defined**

The agent's behavior comes from markdown files in the repository, both playbooks and policy, and all of them are changed by pull request.